Propagating OpenTelemetry trace context on a Claude API call made over raw HTTP from Python takes an import, a dict and one method call. The dict holds the API key read from the `ANTHROPIC_API_KEY` environment variable, the API version `2026-10-21` and a JSON content type:

```python
import os
from opentelemetry.trace.propagation.tracecontext import TraceContextTextMapPropagator

headers = {"x-api-key": os.environ["ANTHROPIC_API_KEY"], "anthropic-version": "2026-10-21", "content-type": "application/json"}
TraceContextTextMapPropagator().inject(headers)
```

Once the dict exists, it is handed to the `inject` method, which writes the active span's `traceparent` header into it. The class doing that work is `TraceContextTextMapPropagator`.